**Q: I've run Sanity for years and handle the admin side more than the writing. My understanding is that the Claude connector also reaches projects, datasets and even CORS settings, not only documents. Have I got that right?**

You have. The Sanity connector in the Claude marketplace lists eight tools on that side. For projects and organizations, it has `create_project`, `list_projects`, `get_project_studios` and `list_organizations`. For datasets, it has `create_dataset` and `list_datasets`. The other two are `list_embeddings_indices` and `add_cors_origin`, which is the CORS tool you were thinking of. Together these make up a third of the connector's 24 tools, with the rest covering documents, schemas, rules and documentation.